**CLAUDE.md compared with a skill in Claude Code**

CLAUDE.md loads automatically in every Claude Code session and cannot trigger workflows. It is the place for what Claude should always know: coding conventions, build commands, project structure, and "never do X" rules. A skill also stores instructions, but it loads on demand and can trigger a workflow with `/<name>`. Skills hold reference material that Claude needs only sometimes, such as API docs and style guides, and triggered workflows such as deploy, review, or release.